Alerts built on self-hosted runner logs may need new match strings after Claude Code 2.1.345, which changed several log lines. A runner's exit is marked by `account workload drained`, and the other lines to look for are `RefreshToken call:` and `IssueSessionToken call:`. A hook that fires twice on a runner can trace back to the same version: background hooks in the host's `settings.json` began running even when a project lists an identical hook, so each should be kept in a single location.